Gathering candid feedback from workers through a voice survey tool is one use of Claude at a mission-driven lender in the Bay Area, and an underwriting co-pilot is another. When CEO and President Bulbul Gupta and Chief Data Officer Sachi Shenoy spoke with Anthropic in June 2026, the underwriting co-pilot was still in early development. Both lead work at Pacific Community Ventures, a community development financial institution (CDFI) that uses Claude across its work.